**`_meta.io.modelcontextprotocol.registry/publisher-provided`**

`_meta.io.modelcontextprotocol.registry/publisher-provided` is the place for custom metadata when publishing a server to the Model Context Protocol (MCP) Registry, which is currently in preview. Whatever sits under it is preserved on publishing, so publishers can include metadata specific to their own publishing process.

```
_meta.io.modelcontextprotocol.registry/publisher-provided
```

The size limit is 4KB, counted as 4096 bytes of JSON. Publishing fails if the custom metadata exceeds it.